Before leaving for the night, a game developer set several improvement rounds going on her character-dialogue generator. In the morning the first round had not started. The session was waiting for someone to approve running the eval command.

This is a known risk in the `/claude-api hillclimb` loop, which improves a Claude-powered app through repeated runs of a fixed eval. A permission prompt can stall an unattended round, meaning a round that nobody is watching. The prevention comes before the first unattended round: the user is shown the exact eval runner command and asked to allow it for the session. With that approval in place, later rounds launch the runner without stopping at a prompt. She should keep the approval to that one command, since whatever it executes runs under her standing approval.